A property manager named Leila is creating her Claude account when this message appears after she submits her number:

```
Error sending code. Double check your phone number.
```

Her coworker hit a related snag with no error at all. He reentered his number, waited, and still never got a text.

Both cases have the same remedy in Claude's phone verification, the sign-up step that texts a code to the user. When that error message is displayed, or when no code arrives by text even after reentering the phone number, the person needs to try a different phone number to verify the account. The replacement must come from one of Claude's supported locations and be able to receive texts, which rules out VoIP numbers, Google Voice, app-created numbers and landlines.